After a reorganization at a hospital supply company, Oksana's dashboard of Claude project activity by department shows a blank bar. She had been using each department's display name as the lookup key, and one group was deleted.

Her dashboard reads the Claude API's Get Project Usage endpoint (`GET /v1/organizations/analytics/projects`), which is available on Claude Enterprise with a `read:analytics` key. When a request uses `group_by[]=rbac_group_id`, rows can include `rbac_group_name`, the resolved display name of the RBAC (role-based access control) group. It is returned next to `rbac_group_id` when name resolution is available, and it is null if the group has been deleted or its name could not be resolved. The stable key is `rbac_group_id`. Oksana should join and store on that identifier, show `rbac_group_name` only as a label, and fall back to the ID when the name is null.